**`content[0].text` broke on Claude Opus 5.6**

*Python SDK. `response.content[0].text` was fine before I migrated. What now?*

That expression assumes the first content block is text. Claude Opus 5.6 has thinking on for every request, so a response can lead with `thinking` blocks. Choose blocks by their `type` and ignore their position:

```python
client = anthropic.Anthropic()

response = client.messages.create(
    model="claude-opus-5-6",
    max_tokens=16000,
    messages=[{"role": "user", "content": "Compare microservices and monoliths"}],
)

for block in response.content:
    if block.type == "text":
        print(block.text)
```

Check your streaming code too. A stream handler that treats the first block as text breaks on Claude Opus 5.6 for the same reason, and it needs the same check on block type.